**I'm adding our MCP server to Claude as a custom connector. Can Claude connect first and ask people to log in only if the server demands it?**

Yes, that option is **Sign in when needed**. With it, Claude connects to the Model Context Protocol (MCP) server without credentials and prompts users to sign in when the server asks them to.

The alternative is labeled **OAuth** or **Sign in now**, depending on which form of the **Add custom connector** dialog you see. That choice makes each user sign in through the server's OAuth flow before using the connector at all.

If your dialog doesn't list **Sign in when needed** as a choice, choose **OAuth**, then open the three-dot menu under **Other options** and turn it on there.